**Our telemetry backend's token rotates, so a static header won't last. How do I keep Claude Code's OpenTelemetry exports authenticated?**

Set `otelHeadersHelper`. This Claude Code setting points at a command of yours that produces the headers to attach to OpenTelemetry exports, and it is meant for backends whose tokens rotate. It covers exports sent over `http/protobuf` or `http/json`. Claude Code runs your command once at startup and again periodically, so newer tokens get picked up. The command has to print a JSON object to stdout in which the header values are strings.

```json
{
  "otelHeadersHelper": "/bin/generate_otel_headers.sh"
}
```